**Worked example: reading the last events of a workflow run**

An agent in Claude Managed Agents (beta) has started a dynamic workflow run over a few hundred documents. The client streams the session's primary thread. Suppose that the run's lifetime passes while one phase is open and one of the run's threads is waiting on the client. The observations below can each be misread.

*Status events arrive for threads that the client never created.* Lifecycle events of a run's threads, namely `session.thread_created` and `session.thread_status_*`, are cross-posted to the primary thread, while their message events are not. Thread webhooks fire as well. The client reads `session_thread_id` to learn which thread each status describes.

*One thread went `idle` earlier.* The client kept it marked active, since an idle run thread can continue.

*`session.thread_status_terminated` arrives for the waiting thread.* The server archives every run thread by the end of the run at the latest, and stops it first if it is running or waiting. The call that was waiting on the client is now void. Threads that terminated earlier may have been archived right after returning results, but the event looks no more informative there: it means done, and no event records what a thread returned to the workflow.

*`workflow_run.phase_ended` precedes `workflow_run.status_ended`.* This order is guaranteed for a phase still open when the run ends, as every started phase ends. Had the session been archived, neither event would have come on the stream, and the client would list the session's events to read them.

*The agent begins a turn with no visible trigger.* Following `workflow_run.status_ended`, the server gave it an ending notice. No stream shows that notice, and no `agent.thread_message_received` from the run stands in for it.